Anthropic's article "Best practices for prompt engineering for 2026" lists four practices for writing explicit prompts. The first is to lead with a direct action verb such as "Write," "Analyze," "Generate" or "Create." The second is to skip preambles and go straight to the request. The third is to state what the output should include, not just what the model should work on. The fourth is to be specific about expectations for quality and depth.